**How to Open a New Matter with the ai-governance-legal Plugin**

In the ai-governance-legal plugin from Anthropic's claude-for-legal repository, the matter-workspace skill gives each client engagement its own folder. These steps assume that matter workspaces are enabled.

1. **Choose a slug.** A slug is the matter's short identifier, written in lowercase with hyphens, such as `zenith-renewal`.

2. **Run the command.**

```
/ai-governance-legal:matter-workspace new zenith-renewal
```

3. **Pass the duplicate check.** The skill has Claude confirm that the slug is in neither `matters/<slug>/` nor `matters/_archived/<slug>/`. If it is already taken, you are asked for a different one.

4. **Answer the intake interview.** It covers seven items:
   - The client is the party you represent, or the internal business unit if you are in-house.
   - The counterparty is the other side, and there may be several.
   - The matter type is one of use case (internal), vendor AI review, AIA (AI impact assessment), regulatory change, policy project or other.
   - The confidentiality level is standard, heightened or clean-team. Heightened prompts extra care in cross-matter settings.
   - The key facts take 2–5 sentences on what the matter is about, who the stakeholders are and what is at stake.
   - The matter-specific overrides record departures from the practice playbook.
   - The related matters are given as the slugs of any connected matters.

5. **Review the files.** The skill writes `matter.md`, starts `history.md` with a single "Opened" entry and creates an empty `notes.md`.

6. **Decide whether to switch.** The skill instructs Claude not to make the new matter active automatically. You are asked whether you want to switch to it now.